**Skipping empty thinking deltas is harmless, right?**

*My handler returns early whenever `delta.thinking` is an empty string. I just turned on the beta token estimates for my Claude API stream and my counter never moves.*

That early return can discard the estimates. Once you send the `thinking-token-count-2026-05-13` beta header, a `thinking_delta` event may hold a number and no text at all:

```sse
event: content_block_delta
data: {"type":"content_block_delta","index":0,"delta":{"type":"thinking_delta","thinking":"","estimated_tokens":150}}
```

Here `thinking` is `""` while `estimated_tokens` is `150`, meaning roughly 150 reasoning tokens since the last estimate. Read `estimated_tokens` from the delta before you test for empty text, and tolerate `null` when an event has no estimate. If the counter still stays at zero, check `display`: apart from Claude Opus 5.6 and Claude Sonnet 5.6, models give no estimates with `"summarized"`.